Test tooling, for example a parity harness made only of test code and its build files, gets no verdict in Claude Code's code-modernization plugin; it appears as not judged. What does get judged depends on how the system (`$system`) was modernized. A reimagine contributes each service under `modernized/$system-reimagined/`, a rewrite contributes each folder under `modernized/$system/`, and a same-stack uplift contributes the working copy `modernized/$system-uplifted/`, whose units `BASELINE.md` names. The `modernize-verify` command sorts the built code this way.